`limit` is an optional numeric query parameter on the Claude API's beta List Eligibility Lists endpoint, `GET /v1/user_profiles/eligibility_lists`. It caps how many versions of an eligibility list the response returns. Accepted values run from 1 to 1000, and the default is 20. Calling this endpoint requires that Anthropic has approved the platform for it.

```bash
curl -G https://api.anthropic.com/v1/user_profiles/eligibility_lists \
    -H 'anthropic-version: 2026-10-21' \
    -H 'anthropic-beta: platform-efs-attestation-2026-11-05' \
    -H "Authorization: Bearer $ANTHROPIC_API_KEY" \
    -d 'policy=efs_edc_20261119' \
    -d 'limit=100'
```